Pointing an existing Claude Tag Terraform resource at a different Slack channel is a replacement and not an edit. Terraform destroys the resource and re-creates it, because the channel's identifiers have no in-place update. There is also an ownership condition: the channel has to be in a workspace that belongs to the organization. Both rules apply to the `slack` argument, which holds `channel_id` and `workspace_id`, on the Anthropic Terraform provider's `anthropic_beta_claude_tag_slack_channel` resource.